On her first day with a meeting-bot prototype, a junior developer asks which call has to come first before the program can do anything with Zoom on Linux.

According to the Zoom plugin's video-sdk skill in Anthropic's knowledge-work-plugins repository, the entry point of the Zoom Video SDK for Linux is `CreateZoomVideoSDKObj()`, which returns the `IZoomVideoSDK` object that sits at the top of the SDK's hierarchy. The next step is `initialize()`, which takes a `ZoomVideoSDKInitParams` structure and must be called before any other SDK operation.

```cpp
IZoomVideoSDK* video_sdk_obj = CreateZoomVideoSDKObj();

ZoomVideoSDKInitParams init_params;
init_params.domain = "https://zoom.us";

video_sdk_obj->initialize(init_params);
```

Joining a session and every other SDK operation belong after that `initialize` line. The skill's full example also sets logging and memory-mode fields on `init_params` before the call.